`aws:SourceArn` is the condition key that limits the service principal `aws-external-anthropic.amazonaws.com` to workspaces in your organization's AWS account. In a KMS key policy for customer-managed encryption keys (CMEK) on Claude Platform on AWS, it must stay on both statements naming that principal: the encrypt and decrypt one and the `kms:DescribeKey` one. It matters because all organizations on the platform share the principal. Here `<AWS_ACCOUNT_ID>` is the account hosting your organization:

```json
"ArnLike": {
  "aws:SourceArn": "arn:aws:aws-external-anthropic:*:<AWS_ACCOUNT_ID>:workspace/*"
}
```